Faster adoption loses to a constraint in the worked example of Claude Academy's course on deploying Claude Enterprise. The ambition is daily use of Claude across five business units by quarter's end, tracked as weekly active usage per unit. The constraint is zero security escalations from the financially regulated Payments & Trust unit, so a quicker route that endangers it is passed over for a slower one. The fictional company holding this rollout objective is Pluto.